**Q: Did Opus 5.6 and Sonnet 5.6 ship to different clouds? I want both models from one vendor.**

They shipped to the same places. At their launch on December 21, 2026, Claude Opus 5.6 (`claude-opus-5-6`) and Claude Sonnet 5.6 (`claude-sonnet-5-6`) were both available on the Claude API and on these cloud platforms:

- Amazon Bedrock (`bedrock-runtime`)
- Claude Platform on AWS
- Claude Models on Google Cloud (Anthropic managed)
- Claude Models on Google Cloud (Google managed)
- Claude in Microsoft Foundry

Any one of them carried both models. For Claude Opus 5.6, cloud platform users were also told to check that they meet its data retention requirement, which is 30 days unless the organization is eligible for zero data retention (ZDR) with that model.